Claude Platform's Batch API exchanges immediacy for price. Results arrive at any point within 24 hours, and in return every token of the request costs 50% less, cached tokens included. That trade sets a routing rule. Any request with nobody waiting on its result should go through the Batch API. Requests where someone is waiting for the answer should remain on the interactive path.